Adding a seat, getting a feature turned on or sorting out access on a Claude Team or Enterprise plan are matters the organization manages, so a member's first stop is their own organization. The right person is the internal help contact when Owners have named one, and the Primary Owner when they haven't. To see which applies, the member can check Settings > Account, where that person is usually shown.